**I'm writing acceptance criteria for the quoting part of a Claude insurance chatbot. Which behaviors need a line item?**

The "quote generation" task in Anthropic's car insurance example for Claude Platform gives you four:

1. Claude asks appropriate questions to determine quote eligibility.
2. Claude adapts its questions based on the customer's responses.
3. Claude submits the collected information to the quote generation API.
4. Claude presents the provided quote to the customer.

The third step happens through tool use: Claude sends a request to use the quote generation API tool with the information gathered from the customer. For the fourth, Claude synthesizes the tool's response into a natural reply containing the quote.